After upgrading his MacBook to macOS Tahoe, a backend engineer notices that pressing `Cmd+Esc` in VS Code no longer does anything for the Claude Code extension. He has been clicking into the prompt box with the mouse ever since.

The conflict comes from macOS. On macOS Tahoe and later, the system's Game Overlay claims `Cmd+Esc` by default, so VS Code doesn't receive the keystroke and the Claude Code VS Code extension can't react to it.

He can free the shortcut in the system settings:

1. Open **System Settings > Keyboard > Keyboard Shortcuts > Game Controllers**.
2. Uncheck **Game Overlay**.

With Game Overlay unchecked, the shortcut is free for VS Code. Someone who would rather keep the Game Overlay shortcut can rebind the extension's `Claude Code: Focus Input` command to other keys instead.